**A help-desk checklist for messy early copies**

Tickets are piling up for Wen, a help-desk technician: blank project descriptions, tasks without folders, projects listed twice. All come from computers where Claude Desktop on third-party (3P) ran its automatic copy of earlier third-party sessions on a version before 5.11492.0. An update doesn't change what already arrived, so users repair these items by hand:

* If a project description is missing, enter it again on the project's page.
* If a task's folder isn't connected, connect it again.
* Attach again the files that were attached to sessions.
* Where projects appear twice, archive the unneeded ones. Where scheduled tasks appear twice, delete the unneeded ones.
* Set the permission mode of each scheduled task again.

The last item explains stalled runs. After such a copy, every scheduled task waits for the user's approvals until its mode is set.